An Anthropic workspace webhook fires for every `session.status_idled` event in the workspace, the event sent when a Claude Managed Agents session goes idle. In a shared workspace that includes sessions from other agents, scripts or teammates. The handler of the Slack bridge in Anthropic's claude-quickstarts therefore has to filter before doing anything else: call `sessions.retrieve(id)`, check for the `slack_channel` metadata key, and return 204 if it is absent. This comes before `events.list()` or any other work; otherwise unrelated sessions throw 404 deeper in the handler.